Every Friday, Claude submitted crew rosters to a catering company's staffing service. The submissions stopped the day an admin put that host on the approved list.

The approval was an allow entry in a Claude Tag Bundle (Claude Tag API, beta, Claude Enterprise organizations only). Until then, only the environment's network access setting had let the `POST` through. An allow entry added without `methods` defaults to `GET`, `HEAD` and `OPTIONS`, so a `POST` to its hosts is now refused unless another allow entry or a credential matches it.

The fix is to name the method. Updating the entry with `POST /domains/{domain_id}` replaces the stored list, so the body repeats the read methods:

```json
{"match": {"methods": ["GET", "HEAD", "OPTIONS", "POST"]}}
```

Fields left out of the update, such as `hosts`, keep their values.